Authorization server binding is a requirement on Model Context Protocol (MCP) clients in revision `2026-07-28`. It applies to clients that use pre-registered credentials and to clients that persist client credentials obtained via Dynamic Client Registration (deprecated as of that revision). Those clients MUST associate the credentials with the specific authorization server that issued them, and the association is keyed by that authorization server's `issuer` identifier.